**Does `/add-dir` wait for my hook, and can the hook refuse?**

*My plan is a Claude Code DirectoryAdded hook that inspects the folder and rejects it if a check fails. I figured the add pauses until the script finishes. Right?*

It doesn't pause, and the hook can't reject anything. When a directory is added mid-session, by `/add-dir` or by an SDK client's `register_repo_root` control request, the add completes immediately. Claude Code then runs your DirectoryAdded hook in the background, under the default timeout of 600 seconds.

Because the directory has already been added when the hook starts, these hooks have no decision control. A `continue` field in their JSON output is discarded. Use the event for preparation work on the new repository, such as installing dependencies.